**Q: How do I lock Claude Code to exact model versions on Google Cloud's Agent Platform?**

Assign specific Agent Platform (formerly Vertex AI) model IDs to the `ANTHROPIC_DEFAULT_*_MODEL` environment variables. Each one pins a model alias to a version. In Bash or Zsh:

```bash
export ANTHROPIC_DEFAULT_OPUS_MODEL='claude-opus-4-8'
export ANTHROPIC_DEFAULT_SONNET_MODEL='claude-sonnet-5'
export ANTHROPIC_DEFAULT_HAIKU_MODEL='claude-haiku-4-5@20251001'
```

The PowerShell equivalent:

```powershell
$env:ANTHROPIC_DEFAULT_OPUS_MODEL = "claude-opus-4-8"
$env:ANTHROPIC_DEFAULT_SONNET_MODEL = "claude-sonnet-5"
$env:ANTHROPIC_DEFAULT_HAIKU_MODEL = "claude-haiku-4-5@20251001"
```

This example ties the Opus, Sonnet and Haiku aliases to those three versions. Once the pins are in place, you also have the option of hiding older versions from the `/model` picker in Claude Code. Pinning is recommended whenever you deploy to more than one user.